**`baa_confirmation_required`** is a Claude Admin API error code for a failed request to attach a customer-owned Amazon S3 bucket to a workspace under Enterprise Frontier Safeguards (EFS, in beta). It means your organization has a Business Associate Agreement (BAA). The fix is made in the Claude Console: turn on EFS there, and select the checkbox about protected health information.